To cut down on back-and-forth, the maker of a fantasy football advisor hand-wrote a bulk tool that fetches stats for a whole roster at once. Users keep asking for combinations it doesn't cover, such as injury status for only the players with a home game, so each new question needs another custom tool.

Programmatic tool calling in the Claude API removes the need for these combined tools. Claude composes several tool calls into a script, and that script runs in the code execution container. With standard tool use, every call would make its own round trip through Claude's context. Here the script can call the schedule tool, then call the injury tool for the players that qualify, all in one run. The developer keeps small, single-purpose tools, Claude writes the combination that each question needs, and only the script's final output comes back to Claude.